Mei is setting up tooling for a publishing house on Claude Enterprise. Her script looks up the default place where uploaded Plugins land, finds nothing, and stops with an error. Nobody has uploaded anything there yet.

What she is looking for is the organization's library marketplace. A plugin marketplace is where Plugins live, and the library marketplace is the organization-owned one with source `manual` that uploads go to when no marketplace is named. It is created the first time something is put in it. List Plugin Marketplaces in the Claude API (`GET /v1/organizations/plugin_marketplaces`) lists it only from then on, so her script should treat its absence as normal before the first upload.

Adding `owner_type=organization&source=manual` to the query narrows the list to organization-owned marketplaces with uploaded Plugins. The Plugins API is for Claude Enterprise organizations only, and not for those with HIPAA readiness enabled or for Claude Platform (Claude Console) organizations.